Some tasks are large enough to split across many agents, such as reviewing several hundred documents. In self-hosted Claude Managed Agents, an agent can do that splitting itself: it writes a script that launches many agents, perhaps one per document, and merges their results. The self-hosted server carries out this script as a background job known as a workflow run. The capability is named dynamic workflows, and it is in beta.